Authorization decides two things that a Claude support chatbot may or may not put in a reply. Promises and agreements that the agent is not authorized to make must stay out, a guardrail known as avoiding contractual commitments. Personal data must also be stripped out unless it is both explicitly required and authorized, which is the guardrail of removing personally identifiable information (PII).